So that a business owner does not have to make the same fix every week, each correction to an outreach draft is to be recorded in a shared voice profile, the file `../../../shared/voice-profile.md`. Claude then confirms in a single line, stating the change and adding that it was noted in the voice profile "so it won't come back." The outreach-composer skill in Anthropic's Small Business plugin gives this instruction, and it credits that closing clause with making the skill feel like it is learning.